**Microsoft 365 connector for Claude: what it is**

The Microsoft 365 connector links a person's Microsoft 365 account to their own Claude account. Once connected, Claude can search across four Microsoft services: SharePoint, OneDrive, Outlook, and Teams. Every Claude plan offers the connector, namely Free, Pro, Max, Ultra, Team, and Enterprise. For work and school accounts, admin setup in the organization's Microsoft Entra tenant has to be finished first, and each person then makes the connection individually.